**I use an open-source wrapper around the Claude API, and I have a hunch something rewrites my history between turns. How do I confirm it?**

Preserved thinking ties each thinking block to the content before it, and the prefix check fails when that content changes. How you investigate depends on the evidence you have.

If blocks are failing and someone else's library or proxy sits between you and the API, compare the request it sends out with the request you gave it, and bring any difference to its maintainer.

With only a hunch and no error, capture the request bodies of one conversation, choosing one that includes a compaction or a tool change. Compare each body with the previous one, ignoring the turns it newly adds.